**The string `com.anthropic.sdk.csharp*`: spelling and timing**

`com.anthropic.sdk.csharp*` is the OpenTelemetry source name for spans produced by the Anthropic C# SDK when it calls the Claude API. The final asterisk belongs to the value and is typed inside the quotes. Timing matters as well: the tracer provider that adds this name must be registered before the first SDK call that should be traced.

```csharp
using var tracerProvider = Sdk.CreateTracerProviderBuilder()
    .AddSource("com.anthropic.sdk.csharp*")
    .AddConsoleExporter()
    .Build();
```